Starting each AI interaction from the right context depends on an educator having stated their values, goals and constraints. One Claude Academy course has participants do that work and write down their role, their students and their goals in a form they can use again in later collaborations with AI. The result is called a reusable context document, and the course is "AI Fluency for pK–12 educators."